A game studio's tools programmer, Kwame, handles Claude's replies in small increments. His code has one branch, for plain text, and he wants the full list of increment kinds so that nothing falls through unhandled.

That list is `RawContentBlockDelta` in the Claude Messages API, the union type for content block deltas. It has five members:

- `TextDelta`
- `InputJSONDelta`
- `CitationsDelta`
- `ThinkingDelta`
- `SignatureDelta`

Kwame's single branch covers only `TextDelta`, so four of the five types have no handling yet. The others do not all carry text in the same field: `InputJSONDelta` has `partial_json` and `CitationsDelta` has `citation`, where `TextDelta` has `text`. He writes one case for each of the five delta types so that his handling of `RawContentBlockDelta` is complete.